The `iterations` array below comes from a Claude Messages API response in which beta threshold compaction (`compact-2026-01-12`) summarized older context. The `compaction` step read 180,000 tokens and wrote 3,500; the `message` step then read 23,000 and wrote 1,000. Top-level usage equals the `message` entry because it is the only non-compaction iteration. The last entry reflects the effective context size after compaction.

```json
{
  "usage": {
    "input_tokens": 23000,
    "output_tokens": 1000,
    "iterations": [
      { "type": "compaction", "input_tokens": 180000, "output_tokens": 3500 },
      { "type": "message", "input_tokens": 23000, "output_tokens": 1000 }
    ]
  }
}
```